# Code Review: Moving an Internal Tools Repository to Anthropic Python SDK v1.0

The pull request upgrades to v1.0 (August 20, 2026) and proposes replacing all curl-based Admin API scripts with SDK calls. These lines drew comments:

```python
import httpx                 # (1) builds our custom http_client and Timeout

parsed = response.parse()    # (2) .with_raw_response result, async client
```

**Comment 1: wrong HTTP package.** In v1.0 the SDK sits on `httpx2`, an API-compatible, maintained fork. Build the custom `http_client`, the `Timeout`, and any transport from that package. Our test mocks patch `httpx`, so call `httpx2.alias_httpx()` at startup too. Modules using the `DefaultHttpxClient` helpers can stay as written.

**Comment 2: missing await.** On the async client this line has to read `parsed = await response.parse()`.

**Comment 3: Bedrock deployment settings.** One job creates `AnthropicBedrock` with no AWS region configured. It used to get `us-east-1` by default, and under v1.0 it will raise an error.

**Comment 4: runtime and removed features.** The CI image needs Python 3.10 or later. Search the repository for `temperature`, `top_p`, and `top_k` on Messages methods, for `compaction_control` on the tool runner, and for legacy Text Completions calls. All were removed in v1.0.

**Comment 5: only some admin scripts can move.** The Admin API, which administers the organization, reached the SDKs and the `ant` CLI on August 26, 2026, under `client.beta.organization`. Our scripts for invites, workspaces, API keys, and service accounts fall within its coverage. The usage and cost report script does not, since that release left those reports curl-only, along with the Claude Enterprise user-management and analytics endpoints.

**Comment 6: credentials.** For admin calls the SDK reads an Admin API key from `ANTHROPIC_API_KEY` or an `org:admin` OAuth token from `ANTHROPIC_AUTH_TOKEN`. Set one in the job's environment.